**Protecting `claude-config`**

`claude-config` is the config repository that holds a Claude Approvals organization policy, the policy file whose rules apply across a GitHub organization. Its default branch should be protected as part of setup. The reason is reach: anyone who can push to that branch can change the approval rules for the organization's other repositories.